AI-generated regulatory citations are sometimes fabricated, misquoted or stale, so each rule, guidance or enforcement action needs confirming before anyone acts on it. The places to check are Westlaw, the firm's research platform or the issuing authority's website, and the points to check are accuracy, effective date and current status. Items tagged with `verify`, such as `[web search — verify]`, come first because their fabrication risk is higher. This warning, which also notes that no primary-source check has been done, is the closing footer of the reg-feed-watcher digest in Anthropic's claude-for-legal regulatory-legal plugin.